Thumb-typing a long explanation of a tangled bug is slow for Beatriz, a mobile developer out walking her dog. She has a Claude Code cloud session open on her phone and would prefer to talk the problem through aloud.

The Claude app for iOS and Android offers a voice call in a Claude Code session. To start one, she taps the voice button that sits next to the microphone in the message box. The voice button and the microphone are two neighboring controls, and the voice button is the one that begins the call.

There is a condition: the step applies only if she sees the voice button, and the place to look is the empty message box. Beatriz opens her session under the **Code** tab, checks the box before typing anything, and taps the button if it appears.